To set environment variables that apply to Claude's Bash commands after a directory change in Claude Code, have a hook write them to a file that later commands draw on. The variables last only until the working directory changes again through a shell command in the main conversation, at which point Claude Code clears them. The file is the one given by `CLAUDE_ENV_FILE`, and the hook event with this access and this lifetime is `CwdChanged`.